Admin setup for Claude's Microsoft 365 connector has to be finished before anyone in an organization can connect a work or school account. In every tenant, a Microsoft Entra Global Administrator grants a one-time, tenant-wide consent. Without that consent, users see an error during authentication. Team and Enterprise plans need a second step: the Owner or Primary Owner of the Claude organization enables Microsoft 365 for the organization.